**If we take a bad part all the way through the Claude for Manufacturing corrective-action chain, what paperwork do we end up with?**

The `inspection-to-capa` skill lists seven outputs:

- the nonconformance report (NCR) in the plant's controlled template
- the containment plan, ordered by urgency
- the recurrence finding, including whether the previous fix held
- the ranked candidate causes with their discriminating tests
- the drafted 8D, the eight-discipline corrective-action report
- the evidence appendix
- the redacted customer pack

Two approval gates sit along the way. The quality owner confirms the NCR and containment plan at Gate 1, and the redaction diff is reviewed at Gate 2 before anything customer-facing leaves.